**Halfway through a chat, the user of my Go app uploads a second spreadsheet. Do I have to start a new Managed Agents session so the agent gets it?**

No, an open session accepts additional files. Upload the spreadsheet first with `client.Beta.Files.Upload`, which returns a file object, and then hand its ID to `client.Beta.Sessions.Resources.Add` along with the session ID. Both calls are in the beta namespace of the Anthropic Go SDK.

```go
resource, err := client.Beta.Sessions.Resources.Add(ctx, session.ID, anthropic.BetaSessionResourceAddParams{
    BetaManagedAgentsFileResourceParams: anthropic.BetaManagedAgentsFileResourceParams{
        FileID: file.ID,
    },
})
if err != nil {
    panic(err)
}
```

Note the nesting: `FileID` sits inside a `BetaManagedAgentsFileResourceParams` value, which in turn sits inside `BetaSessionResourceAddParams`. Here `file.ID` identifies the uploaded spreadsheet, and `session.ID` identifies the session that is already open.